The `k12-check-for-understanding` skill in Anthropic's `anthropics/k12-teacher-skills` repository sets a writing style for the prose fields of its teacher guide, stated as: "The prose fields are teacher notes, not assessment specs." Claude is told to put one thought in each sentence and keep it under about 35 words. The student is the grammatical subject. A plain phrase comes first, and the technical term follows it in parentheses.